**A small archive can still be too large**

An archive well under 200 MB can be refused if its contents unpack to more than 200 MB in total, or if it holds over 5,000 files, when a Claude Enterprise organization uploads a plugin or version through the Plugins API. Anthropic is able to raise the file count. The request body has a separate 200 MB ceiling, and exceeding it is the case that yields status `413` and error type `request_too_large`, not `400`.